Every single-file download in Priya's export folder ends in `.txt`, including ones that plainly aren't plain text. She runs IT for a logistics firm and assumed her script was mangling the names.

Her script is fine. It calls the Compliance API's Artifact version download, `GET /v1/compliance/apps/code/artifacts/{artifact_id}/versions/{version_id}`, which names files by a fixed rule. The response carries `Content-Disposition: attachment; filename*=utf-8''<name>` (RFC 5987). The `<name>` is `{artifact_id}-{version_id}.zip` for a ZIP archive and `{artifact_id}-{version_id}.txt` otherwise, whatever the content is.

To learn what a file really contains, Priya should read `Content-Type`. It is `application/zip` for a ZIP archive and the stored MIME type for anything else, so her script can pick a suitable extension from it. The response also includes `Cache-Control: no-store, private`.